A small investment research firm wants to automate its sector reports. An analyst currently spends two days reading filings, following leads from one source to the next, and assembling the results into a spreadsheet and a slide deck. The firm's developer tried chaining short prompts together, but what the team wants is one agent that keeps working for hours and hands back the finished files.

Claude Fable 5.2 is the Anthropic model aimed at this kind of job. It is built for demanding reasoning and long-horizon agentic work, meaning tasks in which an agent carries out many steps over a long stretch. Its typical uses match the firm's needs: agent sessions that run for hours, multistep deep research, and analysis carried through to a finished document, spreadsheet, or deck. On the Claude API, the developer selects it with the model ID `claude-fable-5-2`.